**Mapping out notification coverage for Claude Managed Agents. Are there objects that never send a webhook, no matter what I subscribe to?**

Three kinds of object emit no webhook events at all:

- individual memories
- memory versions
- an environment's self-hosted work items

Their parent resources do have events. Memory stores emit `memory_store.created`, `memory_store.archived` and `memory_store.deleted`, and environments emit `environment.created`, `environment.updated`, `environment.archived` and `environment.deleted`. Even deleting a store, which cascades to its memories and versions, produces just the single `memory_store.deleted` event with no per-memory events. If you need to track changes to individual memories, poll the memory-versions endpoints.